A postdoctoral researcher in a neuroscience lab already uses Claude for her work and wants to look for shared scientific datasets from the same place. She asks a colleague whether anything connects Claude to the Synapse data platform.

Her colleague points her to Synapse.org, a plugin listed in the Claude marketplace at claude.com/marketplace/plugins/synapse-org. The listing describes it as "Search and metadata tools for Synapse scientific data." Metadata is descriptive information about a dataset, as distinct from the data itself, so the plugin covers two jobs: finding data in Synapse and learning what that data is.

To set it up, she opens the Synapse.org page in the marketplace and selects "Add to Claude", a link that opens in a new tab.